Dynamic workflows, enabled with `"workflows": {"type": "enabled"}` in the `multiagent_20261001` block, let a Claude Managed Agents (beta) agent start a workflow run: a background program that runs many agents in phases. The agent starts one when its `system` prompt says the task calls for it. Three kinds of task qualify: work with many pieces, parallel work, and a long task that should finish sooner. While the run proceeds, the developer tracks it phase by phase and can read each of its threads. On Amazon Bedrock the `multiagent_20261001` type is unavailable.